# Troubleshooting: two error cards with a named OpenSSH client in Claude Desktop on Windows

A named client is an OpenSSH program, such as the `ssh.exe` of Git for Windows, that an administrator sets in `sshClientPath`, with `sshTransport` set to `system-openssh`, for SSH remote sessions.

## "Ask your IT team to fix the configured SSH program"

**Cause:** the client fails one of Claude Desktop's conditions for its folder, its version, or the source of the two settings.

**Action:** select **View details** and read the `Claude needs:` line. When the line is absent, or mentions only Microsoft's OpenSSH, open `ssh.log` in the logs directory.

## "Ask your IT team about your organization's SSH program"

**Cause:** the sign-in needed a prompt that Claude Desktop can't show with a client that isn't Microsoft's. Prompts for a password, a one-time code, or a key passphrase need a working `ssh-keygen.exe` beside the client and a direct connection. Direct means that the SSH configuration has no `Match exec` line and gives the host no jump host, `ProxyCommand`, `KnownHostsCommand`, `PKCS11Provider`, or `SecurityKeyProvider`.

**Action:** read the cause in `ssh.log`. Without prompts, the only sign-in that works is an SSH key that needs nothing typed.

## Every connection fails right after rollout

Check that the client was installed before the settings arrived, because a missing file fails all SSH connections. Also confirm that application control allows the client, its `ssh-keygen.exe`, and the sign-in helpers, and that both values are in `HKLM\SOFTWARE\Policies\Claude`.

Claude Desktop's built-in SSH client doesn't cover for a missing file. It tries the connection only when the named file exists and either Windows won't start it or it doesn't answer Claude Desktop's test.